# FAQ: the bypassPermissions warning dialog in Claude Code

**When does the dialog appear?**
It appears the first time you start an interactive session with `bypassPermissions` enabled. It asks you to accept responsibility for actions taken without permission checks. Non-interactive mode doesn't display it.

**What do my two answers do?**
Declining makes Claude Code exit. Accepting records the following in `~/.claude/settings.json`, so later sessions skip the dialog:

```json
{
  "skipDangerousModePermissionPrompt": true
}
```

**How do I get the dialog back?**
Delete the key from `~/.claude/settings.json` or change its value to `false`. If the dialog still stays away, check the other settings files where `skipDangerousModePermissionPrompt` can be set.

**I already accepted, so why did it return?**
Look at your `--setting-sources` flag. Passing it without `user` can bring the dialog back despite an earlier acceptance. Include `user` to skip it:

```bash
claude --permission-mode bypassPermissions --setting-sources user,project
```

**Does my acceptance carry over to background sessions?**
Yes, provided it's recorded in user or managed settings. If no acceptance is recorded, Claude Code refuses `claude --bg --permission-mode bypassPermissions`. Start an interactive session, accept the dialog there, and then launch the background session.